**Detailed checklists compared with the final review**

The best-practices reference of the earnings-analysis skill (earnings-reviewer plugin, Anthropic's anthropics/financial-services repository) checks an earnings update, a report on quarterly results, twice. Detailed checklists are verified before delivery, and a quick "5-Minute Final Review" is run before sending. The accuracy and writing style checklists compare with that review as follows.

| Topic | Accuracy and style checklists | 5-Minute Final Review |
|---|---|---|
| Reported results | Numbers match the company's reported results exactly | Results match the press release exactly |
| Estimates | Changes are calculated correctly | Old vs. new is clearly shown and changes are explained |
| Valuation | Valuation math is accurate | Page 1 has a clear rating and an updated price target |
| Charts | Charts match the text descriptions | All 8-12 are embedded, numbered and captioned |

The accuracy checklist also requires that the math check out in all calculations. For its part, the final review asks whether the key takeaways on page 1 are compelling and whether publication falls within 48 hours of earnings.

Wording is the business of the style checklist. Sentences lead with numbers, so "Revenue grew 15% to $1.2B" is preferred to "Strong revenue". The report writes "vs." in place of "versus", stays direct and concise, and covers what is new without rehashing company basics. Vague phrases such as "strong performance" are avoided unless quantified. Its professional standards add four requirements: an institutional tone, terminology that stays consistent throughout, no informal language and proper financial notation.